**Is there a way to run my Facebook ad campaigns from inside Claude instead of jumping back and forth to Ads Manager?**

Yes, a plugin called Facebook Ads by Markifact is listed in the Claude marketplace for that purpose. Its listing says it lets you create, manage and report on Facebook Ads in Claude. The developer is Markifact, and the marketplace files the plugin under two categories, Marketing and APIs, so those are the places to look if you browse by category. The listing has an "Add to Claude" link, and it states that every change the plugin makes waits for your approval.